**The `access` field on a `memory_store` resource**

`access` (`Access` in C# and Go) sets what a Claude Managed Agents session can do with an attached memory store, the beta feature for documents that persist across sessions. It takes `read_write`, which is the default, or `read_only`. For a store mounted as a directory in the sandbox, enforcement happens at the filesystem level. A `read_only` mount rejects writes. Writes to a `read_write` mount create memory versions, which are immutable records of each change, attributed to the session.